**Owner, Marketplace and Approval: where a Claude Tag plugin may come from**

The Owner, Marketplace and Approval conditions limit the origin of plugins added to a Bundle through the Claude Tag API (beta, Claude Enterprise only). Owner requires that your organization owns the plugin or that Anthropic publishes it, which rules out a member's own plugin. Marketplace applies to plugins from an Anthropic-published marketplace and requires that your organization hasn't hidden it. Approval covers some plugins from those marketplaces, which need the marketplace added or the plugin approved in claude.ai beforehand. Failing any of them returns `400` with `plugin_not_available`.